The Claude Code routine fire endpoint, `POST https://api.anthropic.com/v1/claude_code/routines/{routine_id}/fire`, responds as soon as the session for the new routine run has been created. It does not stream the session's output, and it does not wait for the session to complete. The endpoint is an experimental API for starting routines, the saved configurations of Claude Code on the web.